**Two numbers at runner startup**

Some Claude Code self-hosted runners print a second, larger number right after the `This runner needs up to` line. Size the supervisor's stop timeout, the wait between `SIGTERM` and a kill, from that larger figure, because such a runner spends time serving sessions before its graceful shutdown, or drain, begins, and the timeout has to span that period too. This is the case when the runner starts with `--defer-shutdown-max-min`, available in Claude Code v2.1.238 or later. The runner executes cloud sessions in a self-hosted environment, which Team and Enterprise plans get in public beta.